**`base.UserMessage` with an f-string prompt**

`base.UserMessage` wraps prompt text as a user message in a Python Model Context Protocol (MCP) prompt function. The function can hold its text in an f-string, interpolate an argument such as `{doc_id}`, and return a list containing that single message.

```python
from mcp.server.fastmcp.prompts import base

def format_document(
    doc_id: str = Field(description="Id of the document to format")
) -> list[base.Message]:
    prompt = f"""
Your goal is to reformat a document to be written with markdown syntax.

The id of the document you need to reformat is:

{doc_id}
"""

    return [
        base.UserMessage(prompt)
    ]
```